"Time until the user first sees anything" measures the gap between sending a Claude API request and the first visible output on the user's side. It is the headline number for judging a change to streaming or to thinking display, the setting that controls what streams while the model thinks. Two other numbers are recorded next to it as secondary metrics: time to first text and time to finish. They stay in the report because a display setting can make the answer itself arrive later.